A block of text fills the terminal after a rejected command, and the DevOps lead at a meal-delivery company is about to rerun the same request through cURL to learn what the server actually said. She was connecting the company's Google Cloud bucket to Claude.

The rerun is unnecessary. Her command was an Admin API request for customer-owned storage, the Enterprise Frontier Safeguards (EFS) feature, in beta on Claude Platform, that keeps a workspace's Sealed Safety Data in a bucket in the customer's cloud account. Whenever the API refuses such a request, the `ant` CLI prints the response body in full, so everything is already on screen.

The field to find in that output is `error.details.error_code`: `error_code`, nested under `details`, nested under `error`. If the failure is a 401, her short-lived `org:admin` access token needs replacing with a new one.